While reviewing her morning dashboard, Ingrid, a desktop support lead at a university lab, notices that one workstation reported on its cleanup of old transcripts but marked the run as skipped. She is about to ask the researcher who uses it what went wrong, yet the report already holds the answer.

The report is Claude Code's `retention_sweep` OpenTelemetry event, which administrators collect to check the local transcript retention that `cleanupPeriodDays` sets in managed settings. When its `result` is `"skipped"`, Claude Code paused the sweep. The same event carries `skip_reason`, which gives the cause. Ingrid should filter her backend for `retention_sweep` events whose `result` equals `"skipped"` and show `skip_reason` beside each machine.